# Design note: which user actions remove data from memory in Claude Desktop on 3P

Claude Desktop on third-party (3P) keeps memory notes, Claude's short Markdown records about a user, on the device. Where sessions run on the device, several user actions remove content, each with its own boundary.

**Reset memory** is the widest. In Claude Desktop 7.37095.0 or later, turning off **Use memory in sessions** in **Settings > Your Claude** and selecting **Reset memory** turns memory off and deletes that device's notes for tasks, chats, and projects. It spares the `CLAUDE.md` instructions file and notes saved on the device for a different organization. Earlier sessions retain what Claude read from the deleted notes, and Claude can save it again if memory is turned back on. Before 20.24353.0, a running turn can save a new note until it ends. Before 19.9903.0, continuing an earlier session can also produce new notes.

**Asking Claude to forget** is narrow but permanent. In 20.12914.0 or later, Claude can delete the note holding the detail when asked in a task or chat, though not in a scheduled task. The note can't be restored. No approval is requested unless `builtinToolPolicy` sets both `Write` and `Edit` to `"ask"`.

**The box on the Claude's memory page**, in 20.10192.0 or later, lets users describe a change, after which Claude adds, edits, or deletes notes. This sends the list of notes and the notes that Claude reads to the organization's inference provider.

**Saving Instructions for Claude** empties a file without losing text. The box in **Settings > Your Claude** also shows text entered earlier under **Global instructions**. On save, the app keeps that text in the box and clears the `CLAUDE.md` file that held it.